No table cell should be both "not available" (a platform answered without the figure) and "— pending [source]" (nothing has answered yet), so errors need a clear rule. An error reveals nothing about whether a platform holds a field, which leaves that field pending even when the read's status is `OK`, with the error quoted beneath the table. If a source had already answered without the field, a later errored or refused follow-up does not change it from "not available". The rule is part of alts-brief, a skill in Anthropic's Claude for Financial Advisors plugin.